The HIPAA configuration, when applied to an organization, affects the built-in starting permission mode of Claude Code on a specific version range. On v2.1.285 through v2.1.325, a session that is eligible for the configuration has `default` (Manual) as its built-in starting mode. Versions outside that range follow the ordinary default for terminal and VS Code extension sessions, which is `auto` with v2.1.283 or later.